Halfway through a role's grants, Oksana's parser crashes. It expected every row to hold an organization ID, and one row had none. Her patch was to probe each row for whichever ID field happened to exist.

Oksana is reading the Claude API's List RBAC Role Permissions endpoint, which is in beta and serves Claude Enterprise organizations only. In each permission it returns, the `resource` field describes what the permission applies to and is a tagged union: the resource's own `type` value names the kind of resource and determines which identifier fields are present. There are five kinds: `organization`, `connector_tool`, `connector_scope`, `connector` and `all_connectors`.

Her fix is to read `resource.type` first and branch on it, with one case for each of the five kinds. Only in the `organization` case does her code read `organization_id`.